**Glossary: the vocabulary of outcome-driven sessions in Claude Managed Agents**

These terms apply to outcomes in Claude Managed Agents, a beta product that uses the header `managed-agents-2026-04-01`.

**Outcome.** This is a statement, given to a session, of what the finished result should look like and how its quality is measured. The agent pursues that target, evaluating and revising its work until the outcome is met. An outcome is defined by sending a `user.define_outcome` event.

**Rubric.** The rubric is the measuring instrument, and no outcome can be defined without one. It is a markdown document that describes scoring criterion by criterion. A rubric for a discounted cash flow (DCF) model might have headings named Revenue Projections, Discount Rate and Output Quality, each with bullets beneath it such as "Projects revenue for at least 5 years forward."

**Grader.** The grader compares the artifact, meaning the thing the agent produced, with the rubric. Developers do not create it, because the harness provisions it automatically once an outcome is defined. It has a context window separate from the main agent's, which keeps the agent's implementation choices from influencing the evaluation.

**Explanation.** After an evaluation, the grader returns a summary of the criteria that passed and failed, or a confirmation that the artifact satisfies the rubric. The agent receives this feedback as input to its next iteration.

**`max_iterations`.** This optional field on `user.define_outcome` limits the number of iterations. Leaving it out gives the default of 3, and the highest allowed value is 20.